**How can I bring up the Continue with Claude dialog box over and over before it's enabled for my listing?**

**Answer:** Use your connector's test page on claude.ai. Every click of **Connect** or **Test again** on that page displays the dialog box, so you can repeat the flow as often as debugging requires. None of those runs triggers Anthropic's review, which you request separately.

Do this testing before you ask for sign-up from your connector to be turned on. After Anthropic enables the dialog box, there is no way to restrict it to testers, so the test page is your chance to find problems beforehand. The feature is part of Signing in with Claude, which is in beta.